**If I don't specify a scope, the Common Room contact-actions skill sticks to my own segments rather than the whole workspace, right?**

Yes. The first step of the contact-actions skill has Claude fetch the `Me` object in Common Room to get the user's segments. The audience then defaults to "My Segments". A wider audience is used only when the seller asks for one, so a seller who wants to reach contacts beyond their own segments needs to say so in the request. This context loading happens before the audience is defined, cleaned or previewed.